# Worked example: moving a published Claude connector from DCR to Anthropic-held credentials

A team's connector is published in the Claude directory with one URL, `https://mcp.example.com/mcp`. It uses Dynamic Client Registration (DCR), which registers a new client on every fresh connection. The team wants `oauth_anthropic_creds`, where Anthropic holds a client ID and secret that the team created.

**Step 1: ask Anthropic.** A published listing can't switch from another sign-in method on the developer's action alone. The team emails `directory@anthropic.com` with the listing's name and exact server URL, leaves the secret out of the message, and saves the change only after Anthropic confirms.

**Step 2: allow for a client Anthropic already holds.** If Anthropic holds a client for any of the listing's URLs, the portal won't save a client secret or request header values on this published listing until Anthropic removes its client or checks the listing again. An unpublished listing could save them but couldn't go live before Anthropic's check. Both cases go to the same address with the same details and no secret.

**Step 3: enter the secret once.** The developer portal stores the secret on submission and doesn't show it afterward, and reloading before submitting means typing it again. On a published listing Claude uses the client for new connections, apart from cases such as a client entered by an organization's admin or Enterprise Managed Auth sign-ins.

**Step 4: keep DCR running.** Some connections, such as older ones, ignore the portal client. They take the organization's or Anthropic's client if either exists and otherwise rely on the server's DCR or Client ID Metadata Document (CIMD) registration. If the team removed DCR without supporting CIMD, those connections would fail to sign in whenever no such client exists.